Re-laying out video in a Custom UI app on the Zoom Meeting SDK for Windows takes two moves in the partner-built Zoom plugin's example (Anthropic's knowledge-work-plugins repository). The video container is stretched to the window's client rectangle with `Resize`, and only then does every element get its new rectangle through `SetPos`. The example performs this in response to `WM_SIZE` and `onLayoutNotification`.

```cpp
pVideoContainer->Resize(clientRect);
pActiveElement->SetPos(activeRect);
galleryElements[i]->SetPos(r);
```